**The reach of the ZDR exclusion for message threads**

Message threads let a Claude Messages API client send just the newest messages while the server briefly keeps the rest. The beta feature is not eligible for zero data retention (ZDR), and that exclusion stops at the feature's own boundary. Making `/v1/messages` requests with `thread` does not affect a developer's use of other features that are ZDR eligible. Only the threaded requests fall under the thread terms, which include in-memory holding and deletion no more than 1 hour after last use.